An operations lead at a publishing house deliberately trimmed the list of plugins her organization runs ahead of everyone else's, dropping Claude Code's built-in security guard. In the terminal it is gone. She asks whether the same omission removes it from cloud work sessions too.

The guard is the `sec-default` mod, and the list is `prependPlugins`, which defines the prepend tier, the organization's slots above person-installed plugins. An organization's own `prependPlugins` list decides the mod's seat at every reload, which explains what she sees in the terminal. There is one exception. A Cowork cloud session that asks its organization for its managed settings seats `sec-default` by default, and in such a session a `prependPlugins` list that leaves it out does not unseat it. Her omission therefore works in the terminal, while those Cowork sessions keep the mod seated under that default.